The host `api.arcjet.com` is the address reached by the connector in one of the Claude marketplace's security plugins. That connector does not come alone: the same package also carries skills for adding security protection to code and a `security-analyst` component that monitors traffic and investigates threats. The package that bundles the connector, the skills and `security-analyst` is the Arcjet plugin for Claude.